Anthropic's Python SDK allows both synchronous and asynchronous streams of Claude Messages API responses, where a stream delivers the reply incrementally. Like the TypeScript SDK, it provides several ways to stream. The PHP SDK streams through its `createStream()` method. A Python stream opened in a `with` block looks like this:

```python
client = anthropic.Anthropic()

with client.messages.stream(
    max_tokens=1024,
    messages=[{"role": "user", "content": "Hello"}],
    model="claude-opus-5-6",
) as stream:
    for text in stream.text_stream:
        print(text, end="", flush=True)
```